While working through Synapse with Claude, a graduate student notices that she can get information from one project but not from another that her advisor mentioned. She wonders whether she connected something incorrectly.

A likely explanation is the way access works in the Synapse.org connector for Claude. The connector offers search along with retrieval of data and metadata, but access to data is governed by the controls that each Synapse project defines. Some data on Synapse are publicly available. Other data require approval from Synapse's governance team before anyone can access them. If her advisor's project holds data of the second kind, the student needs that approval from Synapse's governance team first, and connecting Synapse.org to Claude does not replace it.